A freelance translator notices that AI tools keep doing things she assumed were out of reach, and it seems to happen more often than it used to. She wonders whether others see the same thing and why.

Seth Hain, SVP of R&D at Epic, the company behind MyChart, reported the same experience in a Q&A with Anthropic. He said people who use AI personally have moments of surprise when they realize what it is now capable of, and that over the last five or six years those moments came "faster and faster, building on each other." He attributed this to two things improving: the core models, and the agentic tooling, which he defined as the layer above the models. Because Epic had given everyone the ability to explore AI, he added, everyone at the company saw the change happen.